Kenji routinely runs thirty-agent code reviews in Claude Code and is tired of being told each one is oversized. His teammate Lena runs similar jobs and never sees the notice, which puzzles them both.

The notice is the `Large workflow` warning for dynamic workflows, scripts that orchestrate many subagents. With the built-in default size guideline, it appears once a workflow schedules more than 25 agents. A size guideline tells Claude how many agents to aim for, and when Kenji picks one himself, its agent count takes the place of the 25-agent threshold. He can choose `large` (fewer than 50 agents):

```
/config workflowSizeGuideline=large
```

The warning also fires when projected tokens pass 1.5 million. Lena's case differs: she works with ultracode on, and such sessions don't show the warning, because enabling ultracode already opts her in to large runs.